If a Java class that posts a user message to a Claude Managed Agents session cannot resolve its parameter types, the package path is worth checking. The message and request classes are not in `com.anthropic.models.beta.sessions`, where `SessionCreateParams` is found. They sit one level deeper, in the `events` subpackage of the SDK's beta models. The two lines to add name `EventSendParams`, for the request, and `BetaManagedAgentsUserMessageEventParams`, for the message event:

```java
import com.anthropic.models.beta.sessions.events.EventSendParams;
import com.anthropic.models.beta.sessions.events.BetaManagedAgentsUserMessageEventParams;
```